Past orders can still be listed for an estimator when a job cannot be priced because a required rate is missing, but they must not turn into a price for the new job. Each order gets its own line and stays labelled as history. Nothing is multiplied out to the requested quantity, and the words "unit price" are not used as a heading for them. Claude follows this restriction under the quote-build skill of Claude for Manufacturing.